Owen tests an HTTP MCP server from a build machine that he reaches over SSH. He completes the sign-in in the browser on his laptop, but the final redirect goes nowhere and the terminal on the build machine never connects.

He is using the MCP Inspector TUI, the Inspector's terminal interface, which suits remote hosts. The TUI finishes an OAuth connection when the browser redirect lands on its loopback listener, by default `http://127.0.0.1:6276/oauth/callback`. That listener runs on the build machine, while the browser that follows the redirect runs on the laptop.

When the TUI is on a remote host and the browser is on another machine, the callback port must be forwarded. Owen forwards port 6276 from his laptop to the build machine, so the redirect reaches the listener and the connection completes without a second press of `c`.